A small studio makes a podcast-editing web app. Its server has already submitted a user's Claude login parameters and received a short reference back. The developer isn't sure whether to repeat the scope, `state` and redirect address when sending the browser onward.

Nothing needs repeating. After a successful pushed authorization request in Sign in with Claude (beta), the back end answers the sign-in click with a 302 redirect to `https://auth.claude.com/oauth/authorize`, carrying only `client_id` and `request_uri`. In Python:

```python
from urllib.parse import urlencode

AUTH = "https://auth.claude.com"

def authorize_url(par: dict) -> str:
    query = urlencode({"client_id": CLIENT_ID, "request_uri": par["request_uri"]})
    return f"{AUTH}/oauth/authorize?{query}"

redirect_to = authorize_url(par)  # answer the click with a 302 to this URL
```

`par` is the dictionary stored from the pushed request, and `CLIENT_ID` is the app's client ID. `auth.claude.com` already holds the other values.